A documentation-linting agent for an open-source robotics library needs three things on every run: the project's GitHub repository in place, a style file beside it, and a workspace that is brought up and retired at the right times. The maintainer is weighing whether to use a donated server.

In Claude Managed Agents (beta), responsibility for all three depends on the environment type.

| Task | Cloud environment | Self-hosted sandbox |
| --- | --- | --- |
| File mounting | Anthropic | You |
| GitHub repository mounting | Anthropic | You |
| Sandbox lifecycle | Anthropic | You |

The sandbox is the isolated workspace where the agent runs commands and handles files. Using the donated server means a self-hosted sandbox, so the maintainer would stage the style file, mount the repository, and manage the lifecycle personally. A cloud environment hands those tasks to Anthropic.